A fantasy-football bot has Claude fetch an injury report and call two roster functions in one step. One function throws an exception, so the bot returns only the other's output and receives this error:

```text
`tool_use` ids were found without `tool_result` blocks immediately after: toolu_01PjgRJLbXrXEMZwDNYLnBqk. Each `tool_use` block must have a corresponding `tool_result` block in the next message.
```

This is the Claude API's client tool error. In a turn that mixes a server tool, which the API runs, with client tools, which your code runs, three kinds of follow-up trigger it: one with content ahead of the results, one that answers just some of the `tool_use` IDs, and one with no `tool_result` blocks. It fires earlier than the error about an unresolved server tool call. The bot must send one `tool_result` per `tool_use` block, with nothing else in the message.